**Closing a browser toolset when the run ends**

*How should I set up and tear down my browser toolset object, including when the loop throws?*

It depends on the language. For the beta browser toolset, the Anthropic Python SDK pattern is a context manager, and the TypeScript pattern is an explicit `close()` in `finally`.

```python
with MyBrowser(backend, url_policy=url_policy) as browser:
    ...  # run your loop here
```

```typescript
const browser = new MyBrowser(backend, { urlPolicy });
try {
  // run your loop here
} finally {
  await browser.close();
}
```

`MyBrowser` is your driver, a subclass of `BetaAbstractBrowserToolset20260801`. `backend` is your wrapper around a browser automation library such as Playwright, and the URL policy is the check the SDK applies to `navigate`. Keep every call inside the block, since a call after `close` raises `ToolsetUsageError`.